While writing onboarding notes, a team lead named Beatriz hits a naming snag. Everyone calls the ask-first behavior in Claude Code "Manual mode", yet the value in their config reads `default`, and new hires keep wondering whether these are two different things.

They are one permission mode. Manual mode, in which Claude Code asks before most file edits, shell commands, and network access, has the config value `default`. The Claude Code CLI also accepts `manual` as an alias for `default` wherever you type the value. Beatriz can write the clearer word on the command line:

```bash
claude --permission-mode manual
```

She can use it for the setting too:

```json
"defaultMode": "manual"
```

Both forms select the same mode as `default`, so her notes can use the name that the team already says aloud.